"Treat the screen as untrusted" is one of the safety rules for the Anthropic Python SDK's beta computer toolset, `computer_toolset_20260801`, which lets a model operate a desktop through a driver you write. The rule covers screen contents, window titles and clipboard text. Your code must never execute them, store them as trusted or forward them unchecked, because a page, document or message on the screen can try to trigger consequential actions.